# Timeline: from joining a Zoom meeting to subscribing to video on Windows

This is the order of events in the C++ examples of the zoom-meeting-sdk-windows skill, which covers the Zoom Meeting SDK for Windows inside the partner-built Zoom plugin.

**Stage 1: the join request.** With `<meeting_service_interface.h>` included, `CreateMeetingService(&meetingService)` supplies an `IMeetingService*`. A listener is attached through `meetingService->SetEvent(...)`, a `JoinParam` is filled in, and `meetingService->Join(joinParam)` runs. Any `SDKError` other than `SDKERR_SUCCESS` counts as a failed join.

**Stage 2: connecting.** The listener, a subclass of `IMeetingServiceEvent`, receives `MEETING_STATUS_CONNECTING` in `onMeetingStatusChanged(MeetingStatus status, int iResult)`.

**Stage 3: in the meeting.** The same method later sees `MEETING_STATUS_INMEETING`, which is where the skill says to start raw data capture.

**Stage 4: raw recording.** The skill requires this before any video subscription. The example confirms that recording can start, starts it, then pauses 500 milliseconds so it can initialize.

```cpp
IMeetingRecordingController* recordCtrl =
    meetingService->GetMeetingRecordingController();
if (recordCtrl->CanStartRawRecording() != SDKERR_SUCCESS) return false;
recordCtrl->StartRawRecording();
std::this_thread::sleep_for(std::chrono::milliseconds(500));
```

**Stage 5: the renderer.** `createRenderer` fills `videoHelper`, an `IZoomSDKRenderer*`, and takes `videoSource`, a renderer delegate (the object that will receive frames).

**Stage 6: subscription.** The resolution is set to 720p and the renderer subscribes to one participant, identified by a `uint32_t` user ID.

```cpp
SDKError err = createRenderer(&videoHelper, videoSource);
if (err != SDKERR_SUCCESS || !videoHelper) return false;
videoHelper->setRawDataResolution(ZoomSDKResolution_720P);
err = videoHelper->subscribe(userId, RAW_DATA_TYPE_VIDEO);
if (err != SDKERR_SUCCESS) return false;
```

**Stage 7: the end.** `MEETING_STATUS_ENDED` reaches the listener when the meeting is over.